**`MissingRequiredClientCapabilityError` in MCP elicitation**

`MissingRequiredClientCapabilityError` is the error that a Model Context Protocol (MCP) server returns when it needs an elicitation mode that the client didn't declare. Elicitation, which lets a server ask the user for input, has two modes: form and URL. In protocol version `2026-07-28`, clients declare their supported modes in the `elicitation` capability of each request. This fragment of a request's `_meta` declares form mode only:

```json
"io.modelcontextprotocol/clientCapabilities": {
  "elicitation": {}
}
```

A server that needs URL mode for such a request must not use it and should return the error.